One implementer, two adversarial reviewers and one fixer handle each unit of code during bulk translation in the Claude Code Migration Kit. This is Step 3 (`prompts/04-translation-kickoff.md`, `scripts/queue_runner.mjs`), which fans the work out over a mechanical queue while the compiler waits. The rules those agents follow have already been stress-tested: a bakeoff between two translations and a pilot on a few nasty files make up Step 2 (`prompts/03-stress-test.md`), from which nothing is kept except changes to the rules.